A computational chemist wants to measure the greasy areas on a designed binder's surface but has only a model of the binder stuck to its target. Should the target stay in the calculation? According to the developability checks reference of Anthropic's Binder Gauntlet skill for de novo miniprotein binders, it should not. Per-atom SASA (solvent-accessible surface area) is computed with freesasa on the binder alone, taken from the complex model with the target deleted. A hydrophobic patch is then defined as a connected set of exposed side-chain atoms within about 5 Å, drawn from the residues A, V, I, L, M, F, W, Y and P, plus C if present. Two numbers are reported from this: the area of the largest patch and the total exposed hydrophobic area.